Acquisition and activation are two categories of L1 (health indicator) metrics in the metrics-review skill of Anthropic's product-management plugin. Acquisition asks whether new users are finding the product, and covers new signups or trial starts (volume and trend), signup conversion rate (visitors to signups), channel mix, and cost per acquisition for paid channels. Activation asks whether new users are reaching the value moment. It covers activation rate (the percentage of new users who complete the key action that predicts retention), time to activate, setup completion rate and first value moment.